**Q: We connected our Claude API agent to several internal systems and the tool definitions now take up much of every request. Can Claude pick them up on demand?**

That is what tool search does. Definitions you defer stay out of the model's context until Claude loads the ones it needs, so fewer input tokens are read up front. Since each uncached input token adds to time to first token, this can help when the first-token wait is what matters. The cost is that tool search can add a call, or add tokens elsewhere, so total latency isn't guaranteed to fall. Compare both setups on an eval of your own tasks. The switch edits `tools`, so make it between conversations.